**Claude Mythos and Claude Fable limits on Max and Ultra plans**

Claude Mythos and Claude Fable models share one allowance on the Max and Ultra plans: together they can use up to 50% of the weekly usage limit. That usage also counts toward the plan's regular usage limits. Once the shared allowance is spent, a user can continue with usage credits, if those are turned on, or switch to another model.